`~/.claude/policy-limits.json` caches your organization's feature policy settings for Claude Code. It's present only for some account types, and Claude Code refreshes it automatically. A sidecar file named `policy-limits.json.stamp.json` records which account or API key the cache belongs to. When you log out, Claude Code deletes both files.